A contract can still be reviewed when an organization has not configured a negotiation playbook, but the result has to be labeled: it reflects general commercial standards and not that organization's specific positions. The alternative is to build the playbook, with Claude helping the user define positions for key clauses. Telling the user that no playbook was found and presenting these two choices is what the review-contract skill, part of Anthropic's Legal Productivity Plugin, instructs Claude to do.